A consultant at a firm on a Claude Team plan wants to invite one client by email to view a deck she built in Claude. An Owner recently allowed public links, so she is surprised that inviting the client isn't possible.

Two separate organization settings govern what artifacts users can share outside a Team or Enterprise organization, and turning on one doesn't turn on the other. External sharing lets users share artifacts with anyone who has the link. Email invitations outside your organization lets users invite specific outside people to an artifact by email.

Her firm enabled only the first. An Owner or Primary Owner needs to go to Organization settings > Artifacts and turn on Email invitations outside your organization. Turning either setting off later interrupts existing access until it is back on, except for public links to individually allowed artifacts.